**Design note: output format for a retrieval tool used by a Claude API agent**

**Goal.** Lower the input tokens that our knowledge-base tools add to each task, following progressive disclosure: give Claude what the task needs and let it fetch anything further.

**Decision 1: narrow accessors.** We expose lookups in the style of `get_policy(claim_id)` and not dumps in the style of `get_all_policies()`. Every list tool takes `limit`, `fields` and `date_range` parameters so that a call can ask for less.

**Decision 2: one copy of each passage per result.** Our search fans out into sub-queries, and the old format printed a list for each one:

```
Query A: [P1] Refund window text   [P2] Appeal steps text
Query B: [P1] Refund window text   [P3] Fee table text
```

The new format prints every passage a single time, notes which queries returned it, and preserves the citation label:

```
[P1] (queries A, B) Refund window text
[P2] (query A) Appeal steps text
[P3] (query B) Fee table text
```

We build this only because repeats are a large part of our input. A project where they are a small share can leave the format alone.

**Rejected: pointers.** Writing "already shown above" in place of the second copy looks compact, but the model may respond by searching again or by dropping facts that it needed.

**Rejected: rewriting history.** Results returned in earlier turns are left untouched. Deduplication applies within the result being returned now.

**Risk and validation.** Narrower tools return less per call, so Claude may need additional discovery turns to gather what a broad dump delivered at once. A smaller input per request does not prove a cheaper task. Each decision ships separately and is validated against our eval on cost per completed task and accuracy.